**Q: I'm an admin and I put a `managed-settings.json` on a test machine, but Claude Code seems to ignore it. How do I find out whether it's being overridden?**

Run `/status` in Claude Code and look for the `Skipped sources` line. Version 2.1.243 (August 25, 2026) added it to list managed settings sources that are present but not applied. A managed settings source is a place that an organization's settings come from, and `managed-settings.json` is one example.

A source appears on that line when a higher-precedence managed source is active. If your file is listed under `Skipped sources`, it is present on the machine, but another managed source outranks it and is the active one.